**From seed documents to saved profile: the order of events in the legal-clinic cold-start interview**

The `cold-start-interview` skill of the legal-clinic plugin (anthropics/claude-for-legal) sets up a law school clinic's context with its supervising professor. The later stages run in this order.

1. **Part 4, seed documents (3-4 minutes).** Claude is to request three things, as many as the professor has: the clinic handbook or procedures doc, filing guides and local court rules, and the intake form, along with a scrubbed example case file if there is one.

2. **End of Part 5, practice-area templates.** If no handbook or intake form was uploaded, Claude offers to draft a starter clinic handbook and intake form from the answers already captured on supervision style, practice areas and jurisdiction. The format is one the professor can edit and share with next semester's cohort.

3. **The re-read.** Before anything is committed to the plugin config, Claude goes back through every answer in order. Contradictions are surfaced with a question about which answer governs. Names, court references or dates that drifted between parts get their final values confirmed. Skipped gaps prompt an offer to fill them now rather than leave them for a `--redo` run of the setup.

4. **Writing the practice profile.** Following the CLAUDE.md template, the profile has six key sections: Clinic profile, Supervision style, Practice-area templates, Jurisdiction, Semester and Handbook path.

5. **Recording the safeguards.** An "Output safeguards" section goes into the plugin config for every skill to apply. It requires an AI-assisted label, confidence indicators, verification prompts and ethical reminders calibrated to the task, and it describes these as "not optional and not configurable."